Late in a revision session, a history student sees a notice from Claude about how many messages she has left. The day before she seemed to send more messages without seeing any such notice, and the difference puzzles her.

Claude for Education has a usage limit, even though a university-sponsored account gives more messages per day than individual plans. The limit varies with three things: message length, file attachments and conversation length. Tonight's session, with long messages and several attached readings in one extended conversation, can therefore count differently from yesterday's brief questions.

Claude shows warning messages about remaining messages before the limit is reached, so the notice means she still has some left. The first warning is a good point to consider Anthropic's usage tips for Claude and plan how to spend the rest.